Smart reports in Claude Enterprise are built from a sample of a team's transcripts. Claude reads that sample and sorts the work into groups called workstreams. The report then shows the spend for each workstream, the deliverables that were produced, and the most common points of friction. The user decides what the report covers by choosing a team, a date range and the products to include.